Realistic customer questions are scarce for a luthier's Claude-powered instrument-repair assistant. The developer has twenty good ones, intends to tune the prompt over many rounds, and assumes that nothing can start until dozens more are collected.

For an eval that will be used for hill-climbing (repeatedly changing the app and re-scoring it), the `/claude-api build-eval` workflow budgets cases and repetitions together, because they trade off. A pass-rate's noise floor is about `1/sqrt(n·reps)`, with `n` cases each run `reps` times, so either number can supply resolution. Two routes reach the same place:

- fifty-plus inputs with a random held-out slice, a portion set aside from the tuning
- fewer inputs with more reps

By the formula, 20 cases × 5 reps and 50 cases × 2 reps both come to about ±10 points. The developer compares that figure with the gain worth acting on.